A coding agent on Claude Opus 5.6 drops a tool from its list partway through a message thread (beta) on the Claude Messages API. It must resend the whole conversation in a create request, and that request can fail with a 400 because earlier reasoning is now invalid. A `system` change has the same effect, and both apply on Claude Opus 5.5, Claude Sonnet 5.6 and 5.5, Claude Haiku 5.5, Claude Fable 5.2 and 5.1, and Claude Mythos 5.2 and 5.1 too. The remedy costs the model its prior reasoning: remove all `thinking` and `redacted_thinking` blocks before sending.